**Q: Can I stop Claude Code from running `curl` or `ssh` for our members?**

In Claude for Government, the setting for this is **Blocked shell commands**, in the Claude Code category of the admin portal's **Config** page. You list command names, such as `curl` or `ssh`, and Claude Code applies them as deny rules for its Bash and PowerShell tools. Nothing is blocked by default. The list reaches the command-line tool after a member signs in, and in Claude Desktop 2.9939.2 or later it can also reach Code sessions. While Claude Code is in early access, the category shows up only once your agency has access.